**Q: I'm setting up Claude Code's self-hosted Agent Proxy and want to test the network lockdown on my runners. Is one run of `egress-check.sh` enough?**

No, run it twice. The self-hosted Agent Proxy is in public beta, and its runners sit under an egress rule that limits what they can reach. The egress check script, `egress-check.sh`, tests that the proxy answers and that other paths, such as DNS, outside hosts and cloud metadata, are blocked.

Start with a control run outside the egress rule, where lines ending in `connects` or `answers` print `FAIL` as expected. A line ending in `is blocked` during that run points to an address you need to fix, unless your network lacks that path. The second run happens under the rule, on a throwaway VM or in a new Kubernetes pod.